**Finance wants a "document processing" line item for Claude. What rate do I give them?**

*Other vendors bill us per page for parsing, so I assume Anthropic has an equivalent charge on PDFs.*

There is no such rate to report. A PDF sent to the Claude API is billed as tokens at standard API pricing, and no additional PDF fee is added. What your finance team should model is token volume, which depends on two properties of each file: the total text extracted from it and its number of pages. Pages matter because each one is also converted to an image that consumes tokens. A longer or wordier document therefore costs more through its token count. Token counting gives you an estimate for a specific PDF.